**Putting Claude Code's agent loop inside your own application**

A developer who wants their own program to run an autonomous agent the way Claude Code does, while controlling tools, permissions, cost limits and output from code, can embed Claude Code's agent loop directly. That loop is the cycle in which Claude requests tool calls and reads their results until the work is done. The standalone package that provides it, in both Python and TypeScript, is the Claude Agent SDK.